**Q:** Getting my machine ready for the self-hosted sandbox poller demos in claude-quickstarts. I was going to drop my API key in `.env` and let `ant` pick it up. Will that work, and what else do I need?

**A:** It won't work, because the `ant` CLI does not read `.env` on its own. Either have a login that `ant auth status` shows, or export `ANTHROPIC_API_KEY` in your shell. The host checks for these Managed Agents demos are:

- `docker version` works for your user.
- `ant --version` is 2.0 or later.
- `jq` is on PATH.

The Python SDK runs only inside the `docker-memory/` image. The `openshell/` demo has further host requirements, and `archil/` needs extra Archil credentials and its own install steps.